**Q: I enabled citations on my documents in the Claude API, so every text block in the response has citations, right? I was going to loop over `content.citations` directly.**

No, some text blocks carry none. In the Claude Cookbook's PetWorld support bot example, which uses `claude-sonnet-5-5`, the opening line and the closing remark came back as text blocks without citations, and only the middle block was cited. For that reason the Cookbook's Python code tests each block first:

```python
for content in response.content:
    if content.type == "text":
        text = content.text
        if hasattr(content, "citations") and content.citations:
            for citation in content.citations:
                print(citation.cited_text)
        formatted_text += text
```

The test confirms both that the attribute exists and that it is non-empty. Blocks that fail it still belong in your output, and they are added as plain text with no markers.